Transcripts from `GET /v1/compliance/apps/sessions/local/{session_id}/messages` are unredacted. This Claude Compliance API endpoint, open to Claude Enterprise organizations, rebuilds a local session (one that ran on a user's machine) from its captured Claude API calls. User prompts, assistant text, tool calls and the text portions of tool results are returned as sent, apart from size truncation. URLs, credentials and personal data in that content are not masked, so handle the response as sensitive.